**My MCP server is slow to start. Will `claude -p` begin working before it's ready?**

On Claude Code v2.1.221 or later, passing `--mcp-config` together with `-p` makes Claude Code wait for still-pending MCP servers before it runs the first turn. The wait lasts up to the `MCP_TIMEOUT` startup timeout, which is 30 seconds by default.

There are two exceptions. A remote server with a cached tool list skips the wait and shows `pending` in `system/init`, the event that reports session metadata in `stream-json` output. In a self-hosted environment, a shorter wait applies instead. To see where each server stands, read the `mcp_servers` array in `system/init`, which gives every server's `name` and `status`.